Log storage costs are climbing at a ride-sharing startup, and its log aggregator prefers structured entries. The developer running the driver-onboarding agent wants fewer lines, each in a machine-readable shape.

Two settings on the self-hosted Claude Managed Agents server handle this. `logging.format` picks `text`, the default, or `json`. `logging.level` sets the lowest level that the server logs; it accepts `debug`, `info`, `warn`, and `error`, and defaults to `info`. Raising it to `warn` leaves the lower levels out.

```yaml
logging:
  format: json
  level: warn
```

The environment variables are `CMA_LOGGING__FORMAT` and `CMA_LOGGING__LEVEL`. After editing `compose.config.yaml` in a Docker Compose install, he runs `docker compose restart cma-server` and checks that `docker compose ps cma-server` shows `healthy`, because the restart succeeds even if the server can't start.